**Grafana's `/api/folders` endpoints**

`GET /api/folders` lists Grafana folders, with the params `limit` (default 1000, acting as page size), `page`, and `parentUid` for nested folders. The grafana-api skill reference in Anthropic's claude-tag-plugins repository gives these bodies for `POST /api/folders` (create) and `PUT /api/folders/{uid}` (update), in that order:

```
{"uid":null,"title":"...","parentUid":"..."}
{"title":"...","version":N,"overwrite":bool}
```

`DELETE /api/folders/{uid}` takes `forceDeleteRules=true` to also delete the alert rules inside the folder.